**brave-chatbot: the Java MCP client example**

brave-chatbot is a Java example of a Model Context Protocol (MCP) client, written for protocol version 2025-11-25. It runs as an interactive command-line application and joins Spring AI's MCP support to the Brave Search MCP Server, with Anthropic's Claude model used for natural language understanding. The chatbot can answer from built-in knowledge, search the web through Brave Search when needed, remember context from previous messages in the conversation, and combine information from multiple sources into one answer.